**Change request: allow Anthropic's service accounts on a storage project**

*To:* Google Cloud organization policy administrators
*From:* platform team

We plan to use customer-owned storage, a feature of Enterprise Frontier Safeguards (EFS, in beta) on Claude Platform that keeps a workspace's Sealed Safety Data in a bucket in our own cloud account. A Terraform setup file from the Claude Console builds the bucket. The first setup step is confirming that our organization's policies let that file create its resources and give Anthropic access.

**Why a change is needed.** Our Google Cloud organization was created in 2025 and still has domain-restricted sharing on, which is the default for organizations created on or after May 3, 2024. It permits IAM grants only to our own members. Without this change, the apply stops with an error such as "One or more users named in the policy do not belong to a permitted customer."

**Requested change.** Our project is governed by `constraints/iam.managed.allowedPolicyMembers`, which lists single accounts. Please add all eight entries, each with the `serviceAccount:` prefix:

```text
serviceAccount:anthropic-efs-ingest@anthropic-storage-us.iam.gserviceaccount.com
serviceAccount:anthropic-efs-read@anthropic-storage-us.iam.gserviceaccount.com
serviceAccount:anthropic-efs-maintenance@anthropic-storage-us.iam.gserviceaccount.com
serviceAccount:anthropic-efs-media-erasure@anthropic-storage-us.iam.gserviceaccount.com
serviceAccount:anthropic-efs-verify@anthropic-storage-us.iam.gserviceaccount.com
serviceAccount:anthropic-efs-transcripts@anthropic-storage-us.iam.gserviceaccount.com
serviceAccount:anthropic-efs-review@anthropic-storage-us.iam.gserviceaccount.com
serviceAccount:service-123456789012@gs-project-accounts.iam.gserviceaccount.com
```

Seven of these belong to Anthropic. The eighth is our project's own Cloud Storage service agent, which uses the bucket's encryption key. Its address contains our project number, `123456789012`.

If another sharing constraint also applies to this project, it has to be changed too, because every applicable constraint needs the update.

**Timing.** A policy change can need up to 15 minutes to take effect, so tell us when it is saved and we will wait that long before applying.